**I'm comparing two prompts on Claude Managed Agents and passing `agent=AGENT_ID` for both runs. I assumed that sticks to the version I originally created. Is that wrong?**

Yes. In the Python SDK, a plain string in the `agent` argument of `client.beta.sessions.create` resolves to whatever the agent's latest version is. After an update, both of your runs would hit the newest prompt. To fix a session to one exact version, pass an object instead:

```python
session = client.beta.sessions.create(
    agent={"type": "agent", "id": AGENT_ID, "version": version},
    environment_id=ENV_ID,
)
```

Here `version` is the number you want to test, such as 1 or 2, and `ENV_ID` is the ID of the Environment, the container template the agent runs in. A controlled comparison between prompts needs this pinned form.